**Hook events in Claude Code**

Hook events are the moments at which Claude Code runs hooks, which are pieces of deterministic code attached to fixed points in a session. Claude Code fires around 30 hook events over the course of a session. They line up with points in the agentic loop such as the session starting, a prompt coming in, a tool being called and the turn ending. The hooks reference lists every event, though a small handful, including PreToolUse, PostToolUse, Stop and SessionStart, are the ones used again and again.